**Role prompting with XML tags for contract analysis**

Role prompting with XML tags means giving Claude a specific role context, such as General Counsel, inside XML tags in the prompt. In contract analysis, this context helps Claude catch critical legal issues and risks that it might otherwise miss. The claim appeared in the evaluation of the Claude Cookbook guide on retrieval augmented generation, published July 2, 2024, in the Claude 3 era. In that run Claude 3 Haiku generated the answer and Claude 3.5 Sonnet judged it to match the reference answer.